Before building a worker from scratch for Claude Managed Agents, check whether the sandbox vendor you use has already written instructions. A worker is the process that executes an agent's tool calls on infrastructure you control, under the beta self-hosted sandboxes feature. Vendor-written guides exist for Vercel, Superserve, Namespace, Modal, GKE Agent Sandbox, Fly.io, E2B, Daytona, Cloudflare, Blaxel, and AWS Lambda MicroVMs. For Kubernetes, Anthropic points to its Helm chart.